Aisha makes commercial signs. Her bids end with a polite line about hoping to hear back, and then customers sit on them for weeks.

The proposal-builder skill in Anthropic's Small Business plugin closes a proposal differently. Its "Next step" section is one sentence, and it must be an actual instruction rather than "we look forward to hearing from you". The skill's example reads:

```
Sign below and I'll order the units. Lead time is 3 weeks from deposit.
```

Aisha's version would tell the customer what to do and what follows once they do it.

The signature block comes after that as the last section. It has space for both parties, with dates. When DocuSign routes the proposal, its fields go in the signature block.